**Which nearby agents and sessions Claude can reach**

Claude Code sessions on the same machine, background ones among them, are within Claude's reach for messaging, but each shows up in the listing only if it binds an inbox socket. A running local session without that socket has no row. Claude can also reach agents that run inside the current session (subagents) and the teammates on this session's own agent team. All three kinds appear as rows when you run `/list-agents`.